A difference between a token's scopes and the client's scopes causes Zoom to reject a refresh token. Although the message, "Refresh token invalid.", does not mention scopes, the Zoom plugin's `oauth-errors.md` reference names a scope mismatch as the cause and tells developers to compare token scopes against client scopes. Zoom assigns this OAuth failure the error code 4711.